**Who decides when Claude for iOS updates: two colleagues compared**

Two people both notice that Claude for iOS seems to lack the latest features. What each can do depends on how the app reached their phone.

Priya uses Claude for iOS on her own phone. Missing features can be a sign that the app needs a manual update, so she follows Apple's instructions for updating through the App Store. She opens the App Store, taps her photo at the top of the screen (the "My Account" button serves the same purpose), and scrolls down to the pending updates. Claude for iOS is listed, she taps "Update" beside it, and the app updates to the newest version.

Marcus works at a company on an Enterprise plan. His phone runs Claude for Intune, which is the name of the managed version of Claude for iOS built for Enterprise plans, and his company installed it through Intune. Under that arrangement his IT team controls when the app updates, so the schedule is theirs to set and not his.

The deciding question is whether an organization installed Claude for Intune through Intune. If it did, IT controls update timing. For Claude for iOS as Priya has it, the manual route is Apple's App Store sequence: open the store, tap "My Account" or your photo, scroll to pending updates, and tap "Update".